**Serving a skill whose content is generated**

Some MCP servers generate skill content, so they cannot publish stable digests for its files. Such a skill may be refused by a host. Where it is accepted, the frontmatter check remains mandatory, and an approval that the user gave earlier does not extend to whatever the server might produce later. A server signals this case under the MCP Skills extension by giving the entry's `resources` field the value `"dynamic"`:

```json
"resources": "dynamic"
```